**`medium` effort and above: prompts don't stop Claude Fable 5.2 from thinking**

`medium` is the effort level from which a no-deliberation prompt line proved ineffective in Anthropic's testing of Claude Fable 5.2. Effort is the parameter that controls how deeply the model thinks. At `medium` and higher levels, Claude Fable 5.2 went on thinking despite an instruction such as "answer directly without deliberating," which Claude Fable 5.1 usually follows. Take these lines out of prompts for Claude Fable 5.2, and select a lower effort level when less thinking is wanted.